To tell Claude how it thinks about risk, reviews launches and structures advice, Anthropic's legal team needed one afternoon and wrote no code. Its method was to direct Claude to material the team had really produced: memos, risk frameworks and policy docs. What came out of that afternoon was a collection of markdown files, which together form the Legal plugin for Claude Cowork.